**Our analytics workspace is capped but only busy at night. What do the other Claude API workspaces get during the day?** *A teammate insists they're stuck with the leftover slice around the clock.*

Your teammate is mistaken. The other workspaces get the remainder of the organization's limit plus whatever the capped workspace isn't using.

Take an organization limit of 2,000,000 input tokens per minute for a model, with analytics limited to 1,500,000. While analytics runs at its full 1,500,000, the others share 500,000. When it draws 1,000,000, they have 1,000,000. During the day, with analytics at zero, all 2,000,000 are available to them. The cap is a ceiling on that workspace, not a reservation. Per-workspace rate limit configuration isn't available on Claude Platform on AWS.